A new job will keep Farid away from open source for most of a year. He is a Maintainer in the Model Context Protocol (MCP) project and wants to know whether his merge rights will be waiting for him.

MCP's inactivity rules say that they may not be. Maintainers with no contributions for 6 months may be moved to emeritus status after Core Maintainer review, and the move revokes their merge rights. Emeritus status keeps a person's recognition but carries no duties or privileges. If that happens, Farid repeats the security and governance onboarding when he returns.

The threshold for Members, the established contributors one rung below, is shorter. Members with no contributions for 3 months may be moved to emeritus status, and returning Members go through a simplified re-familiarization. In both cases the move is possible rather than automatic.